**Q: Why does the forecast tool in the TypeScript MCP weather example hit the weather API twice, and why do I only get a few periods back?**

The first request finds out where the forecast lives, and the second fetches it. In the Model Context Protocol weather example server, `get_forecast` begins with the NWS API's points endpoint, formatting each coordinate with `toFixed(4)`. That response contains the forecast URL, which the tool then requests:

```typescript
const pointsUrl = `${NWS_API_BASE}/points/${latitude.toFixed(4)},${longitude.toFixed(4)}`;
const pointsData = await makeNWSRequest<PointsResponse>(pointsUrl);
const forecastUrl = pointsData?.properties?.forecast;
if (!forecastUrl) {
  throw new Error("Unable to fetch forecast data for this location.");
}
const forecastData = await makeNWSRequest<ForecastResponse>(forecastUrl);
```

`NWS_API_BASE` is the API's base URL, and `makeNWSRequest` is the server's request helper. The short result is deliberate: the tool keeps only the next 5 periods with `rawPeriods.slice(0, 5)`.